**I listed the bundled `/verify` skill in my Claude Code subagent's `skills` field and it isn't preloaded. Why?**

Preloading pulls from the same set of skills that Claude is able to invoke. A skill that sets `disable-model-invocation: true` falls outside that set, so the `skills` field can't inject it into a subagent's context at startup. The bundled `/verify` skill is covered by this restriction, as Claude can't run it on its own.

If a different skill fails to load, it may be missing or disabled, for instance by your organization's policy. In that case Claude Code skips the skill and writes a warning to the debug log, so look there to find out whether a listed name was dropped.